Adding or updating a credential or domain entry on a Bundle gets the "request that adds" response from the Claude Tag API (beta, Claude Enterprise organizations only) when the organization has restricted changes. The direction of the edit is irrelevant: an update that narrows or blocks access is treated the same way. Deleting the entry isn't prevented by these restrictions, although an organization that uses a customer-managed encryption key (CMEK) can get a `403` on the delete.